**`Layout version` and `Contract version` when absent**

`Layout version` and `Contract version` are header lines of a saved floor layout in the claude-for-manufacturing plugin, written like this in a complete layout:

```
- **Layout version:** 1
- **Contract version:** 2
```

The plugin's floor layout contract says that a layout missing either line is read as version 1. Two defaults then apply to the machine rows. Rows with no `Read` column, the mark for how legibly a label was read, count as `clear`. Rows with no `Status` column count as `proposed`, and because only `confirmed` rows draw figures, they draw none until they are confirmed again.